Four managed policies on Claude Platform on AWS let a principal read a session's metadata, resources, threads (with each thread's events and stream) and conversation history. `AnthropicSelfHostedEnvironmentAccess` does so with an explicit grant, while `AnthropicReadOnlyAccess`, `AnthropicInferenceAccess` and `AnthropicLimitedAccess` do so because their `Get*` wildcards match the action. The history is the event stream served by `GET /v1/sessions/{id}/events` and its `/events/stream` counterpart. A single IAM action, `GetSession`, authorizes all of these reads.